**Q: Can I get 24-hour times in Claude Code? Or UTC?**

Both are available. Claude Code 2.1.257 added a "Time format" setting, whose key is `timeFormat`, along with a `timeZone` setting. The choices are 12-hour, 24-hour, 24-hour UTC, or a strftime pattern, which is a format string that spells out how a time should be written. These settings apply in two places: the turn-end clock and the timestamps in the transcript view. For your case, 24-hour and 24-hour UTC are both ready-made options, so a strftime pattern is needed only for some other layout.